Devraj, a research software engineer, maintains a folder of hand-written wrappers: one script per database, each called in its own way. Whenever the team's research agent needs another resource, he writes more glue and explains to the agent how to find it.

ToolUniverse addresses this by standardizing tool use. It is an ecosystem for building AI scientists, meaning AI agents that do scientific work with researchers. It lets them discover tools and execute them through two routes: local Python functions, and remote services served through MCP, an open standard.

For use with Claude, ToolUniverse comes as a desktop extension that Devraj installs inside the Claude Desktop App, where it opens a library of 600+ vetted scientific tools. ToolUniverse is open source under the Apache License 2.0, and its source code is on GitHub if he wants to read it.